# A conversation about optional fields in Claude structured outputs (PHP and Java SDKs)

Two engineers maintain services that ask the Claude API for JSON matching a schema, the feature called structured outputs. One uses the PHP SDK and the other the Java SDK, and both derive the schema from a class.

**PHP engineer:** My shipment model lets the courier note be absent. I typed it as nullable and that was enough.

```php
class Shipment implements StructuredOutputModel
{
    use StructuredOutputModelTrait;

    public string $trackingCode;
    public int $parcelCount;
    public float $weightKg;
    public bool $signed;
    public ?string $courierNote;
    public Depot $origin;
}
```

**Java engineer:** What do the first four lines turn into?

**PHP engineer:** In order, `"string"`, `"integer"`, `"number"` and `"boolean"`, inferred from the native PHP 8 types. All four are required, as is `$origin`, because none of them is nullable. `Depot` implements `StructuredOutputModel`, so `$origin` comes out as an object nested inside the shipment.

**Java engineer:** I tried to copy the optional note with Jackson's annotation.

```java
static class Shipment {
    public String trackingCode;

    @JsonProperty(required = false)
    public String courierNote;
}
```

**PHP engineer:** Did that make it optional?

**Java engineer:** No. The Java SDK disregards that `false`. A schema derived from a Java class lists every property as required, whatever I write there.

**PHP engineer:** So `courierNote` is optional in my schema and mandatory in yours.

**Java engineer:** Yes, and anything that consumes both services has to allow for that. On my side I can use `@JsonPropertyDescription` on the field to say what value to give when no note exists.